# Troubleshooting: Claude misuses a tool in the Messages API

**Symptoms.** Your tool loop on the Claude Messages API works, but Claude picks the wrong tool, makes three tool calls for one fact, or sends `0142` when your function needs `MEG-2026-0142`.

**Where to look.** Start with the tool definition, the JSON that tells Claude a tool exists. Claude never receives the function behind a tool. It has only the definition you send and the results you return.

**Wrong tool, or more tools than the question needs.** The part at fault is the `description`. Rewrite it to say what each tool does and when to use it. Then check for overlap. If several tools do nearly the same job, better wording can't help much, because Claude has to guess which of them a question needs. Combine them into one tool with a parameter, such as `fields`, that says which facts to return. Tools with different jobs stay separate.

**Value of the wrong type or format.** The parts at fault are the schema and the examples. Put the format in the parameter's own description inside `input_schema`, and add `input_examples`:

```json
"project_id": {
  "type": "string",
  "description": "Full Meridian job number in the format MEG-YYYY-NNNN, e.g. MEG-2026-0142."
}
```

```json
"input_examples": [
  {"project_id": "MEG-2026-0142", "fields": ["phase", "status"]}
]
```

Each example must be valid against `input_schema`, or the API answers with a 400 error.

**Confirming the fix.** For one failure, change only the part that caused it. Then rerun your eval, a fixed, scored set of test questions with known right answers.